Tomás handles communications for a nonprofit that repairs bicycles. This month he owes the director a story about one partner school's results, a sign-up page for a fundraiser and the monthly email to donors. He wonders whether one part of his Claude setup can write first versions of all three.

The content-creation skill in the Marketing plugin for Claude drafts marketing content across channels. It covers blog posts, social media, email newsletters, landing pages, press releases and case studies, and it is meant for use when writing any marketing content.

Each of his tasks matches a type on that list. The partner school story is a case study, the fundraiser sign-up page is a landing page, and the donor email is an email newsletter. The content-creation skill is one of eight included in the Marketing plugin.